Lucía, a data analyst, sends Claude two questions from a Python script but only ever sees the first answer. She reads output in one loop and assumes it will keep going.

With the Python Agent SDK's `ClaudeSDKClient`, a `receive_response()` loop stops after the next `ResultMessage`, the message that ends a response. Each response therefore needs a loop of its own. She does not have to repeat earlier details, because the client carries the conversation's context from one message to the next:

```python
async with ClaudeSDKClient() as client:
    await client.query("Explain what a median is.")
    async for message in client.receive_response():
        if isinstance(message, ResultMessage):
            print(message.subtype)

    await client.query("How does it differ from the mean?")
    async for message in client.receive_response():
        if isinstance(message, ResultMessage):
            print(message.subtype)
```

Sending the second question after the first loop ends also gives it a separate response.